**What does the full sample server in Anthropic's mcp-builder TypeScript guide actually do?**

It is a single-file Model Context Protocol (MCP) server for a placeholder service called the Example API. It appears as the complete example in the Node/TypeScript MCP Server Implementation Guide (SDK v2), which belongs to the mcp-builder skill in the anthropics/skills repository on GitHub.

The server registers two tools, `example_search_users` and `example_get_user`, and supports two transports. It serves stdio by default, and it serves Streamable HTTP when the environment variable `TRANSPORT` is set to `http`. The header comment of the file says so:

```typescript
/**
 * MCP server for the Example API.
 * Serves stdio by default, Streamable HTTP when TRANSPORT=http.
 */
```